# Design note: distributing company coding standards to Claude Code users

**Goal.** Every developer's Claude Code sessions should start with the company's coding standards in context, while teams and individuals continue to add their own instructions.

**Mechanism.** CLAUDE.md files fit this need. People write them as plain-text markdown, they contain instructions and rules (coding standards, workflows, project architecture), and Claude Code reads them at the beginning of every session. They are the tool for guiding Claude's behavior, and their scope can be a project, a user or an organization.

**Placement.** The standards go in the managed policy CLAUDE.md, the organization-wide file that IT/DevOps manages and that all users share. It is meant for company coding standards, security policies and compliance requirements. The location differs by operating system.

| Platform | Path |
| :- | :- |
| macOS | `/Library/Application Support/ClaudeCode/CLAUDE.md` |
| Linux and WSL | `/etc/claude-code/CLAUDE.md` |
| Windows | `C:\Program Files\ClaudeCode\CLAUDE.md` |

**Layering.** Load order runs from broad to specific:

1. Managed policy
2. User instructions
3. Project instructions
4. Local instructions

The company standards come first, and narrower files follow. For example, a team's project instruction appears in context later than a developer's user instruction.

**Timing inside repositories.** Not every file arrives at launch. CLAUDE.md and CLAUDE.local.md files found in the directories above the working directory are loaded when Claude Code starts, whereas those in subdirectories load on demand. A team with a CLAUDE.md in a service subdirectory should expect it at launch only when a developer starts Claude Code beneath or at that level, and on demand when the session starts from the repository root.